Six months into an AI rollout, a program manager at a freight company notices that leadership attention is fading and that most employees have no idea what their colleagues have achieved.

Anthropic's Enterprise AI Transformation Guide recommends regular "wins reporting" to maintain visibility while scaling. Step 3, "Scale impact," describes it for two audiences.

Executives get monthly updates. These should highlight breakthrough applications, adoption metrics trending in the right direction, and return-on-investment (ROI) calculations that justify continued investment.

Employees get internal channels where they see peers achieving results, such as Slack channels, newsletters, and all-hands segments. The guide's reasoning is that "Social proof drives adoption faster than top-down mandates."

The manager would set up both: a monthly executive update covering those three items, and staff channels featuring coworkers' results.